Signing Claude Desktop users in to an LLM gateway with Google accounts calls for a different route than the app's own OpenID Connect single sign-on. In that sign-in the app sends no client secret, while Google demands one at its token endpoint, including for **Desktop app** clients. For this reason, Google Workspace is ruled out as the identity provider there. The way to get Google sign-in is a gateway that handles the sign-in itself, and a Claude apps gateway is one example.